`validity_until` on the supplier bid record of the claude-for-manufacturing plugin is the date until which a bid holds. It is the date the supplier stated, or the stated period converted to a date in code from `received_at` (the time the bid was received) and shown both ways. Alongside it, the record carries the minimum order quantity in `moq` and `moq_uom`, and the Incoterm or freight term in `freight_basis`, each as stated.